`--environment-id` and `--environment-key` connect the `ant` CLI worker to a self-hosted environment in Claude Managed Agents (beta). The first flag names the environment to poll for work, and the second authenticates the worker with that environment. Each flag has an environment variable that the worker also reads: `ANTHROPIC_ENVIRONMENT_ID` and `ANTHROPIC_ENVIRONMENT_KEY`. You set those variables on the worker host.

```bash
ant beta:worker poll \
  --environment-id "<your environment ID>" \
  --environment-key "<your environment key>"
```